**A wildcard next to a repository of the same owner is refused**

This body breaks a rule of the Claude Tag API (beta, for Claude Enterprise organizations only), because `acme/*` and `acme/api` share an owner in a Bundle's write access list:

```json
{"repositories": ["acme/*", "acme/api", "globex/tools"]}
```

The refusal isn't partial, so `globex/tools` isn't stored either. Moving `acme/api` to `read_only_repositories` while the same request sends `acme/*` for write access also fails, since the wildcard covers it. Both overlap rules and the all-or-nothing outcome come from Update Bundle Repositories.